Two developers share one repository and one settings file. On Ingrid's laptop, which hasn't been updated in a while, Claude Code writes temporary files to the folder that the repository names. On Kofi's freshly updated machine, it ignores that folder.

Their Claude Code versions explain the gap. Before v2.1.251, the `env` block of project settings (`.claude/settings.json`) and local settings (`.claude/settings.local.json`) could set the variables that choose where Claude Code writes its files, such as `CLAUDE_CODE_TMPDIR`, and those that export session content, such as `OTEL_LOG_RAW_API_BODIES`. `HOME` and `XDG_CONFIG_HOME` were the exceptions even then. Before v2.1.290, those two files could also set the dialog timer variables and `CLAUDE_CODE_DISABLE_ATTACHMENTS`, which turns off attachment processing.

From those versions on, Claude Code drops these variables from both files. Kofi sets them in his shell, user settings, or managed settings.